An online pet-supply store gives its order assistant, built on Claude Opus 5.5, a lookup tool whose description ends with today's date. Chats that cross midnight go wrong. A diff of two consecutive requests with `prefix_diff.py` shows this kind of line:

```text
tools: lookup_order description changed at char 23: "...order by id." -> "...order by id. Today is 2026-09-02."
```

On models with preserved thinking, including Opus 5.5 and later, each `thinking` block's `signature` records the set of `tools`, and the Claude API requires a match when the block is replayed. A description or schema rendered with anything dynamic counts as an edit, so the date should come out. The same break occurs when the array is built from live state, such as connected MCP servers, plugins, permissions or a feature flag, and differs between request 1 and request 2. Order alone is harmless, because tools are compared as a name-keyed set.